**Q: Some Claude Code switches are settings keys and some are environment variables. Where do I put each in the Agent SDK?**

Settings keys, such as `includeGitInstructions` or `attribution`, go in the `settings` option, which has that name in both TypeScript and Python. Environment variables, such as `CLAUDE_CODE_DISABLE_CLAUDE_MDS`, go in the `env` option.

TypeScript has a trap: `env` replaces the inherited environment instead of adding to it. Spread `process.env` into the object so your existing variables survive:

```typescript
options: {
  settings: { includeGitInstructions: false },
  env: { ...process.env, CLAUDE_CODE_DISABLE_CLAUDE_MDS: "1" }
}
```

This example turns off two pieces of built-in context: Claude Code's git instructions through a settings key, and every CLAUDE.md file through an environment variable.